**What do I put in the `destination_id` slot?**

*Trying `GET /v1/organizations/telemetry_destinations/{destination_id}` on the Claude API. I assumed I could pass the display name I gave the destination. Is that right?*

Use the destination's ID, not its display name. Retrieve a Telemetry Destination, a beta organization endpoint of the Claude API, has exactly one path parameter, `destination_id`. It is a string, and destination IDs begin with `tdst_`. If the value you are putting in the URL doesn't have that prefix, it isn't a telemetry destination ID.

The human-readable name shows up as the separate `display_name` field in the response. The path should look like this:

```
GET /v1/organizations/telemetry_destinations/tdst_...
```